**Incident write-up: a Managed Agents worker that exited without doing any work**

*Background.* A team runs a TypeScript client for Claude Managed Agents (the `client.beta.sessions` API in `@anthropic-ai/sdk`). Their agent uses custom tools, which the client executes itself and answers with a `user.custom_tool_result` event. One new tool, a data export, could run longer than 325 seconds. A client that real users depend on should start from Anthropic's reference custom tool loop whenever a call can exceed 325 seconds or can need approval, so the team replaced their basic streaming loop with it.

*Symptom.* On follow-up messages in existing sessions, the worker started, exited at once, and left the agent's tool calls unanswered.

*Cause.* The team had kept the old startup order. The basic loop has to open its stream first:

```typescript
const stream = await client.beta.sessions.events.stream(session.id);
// Basic loop: the user.message is sent only after this line.
```

The reference loop needs the reverse. Its first action is to read the session's history, and it ends immediately if the last turn there is over. The worker launched it before the new `user.message` existed, so the latest turn it found was the previous, finished one.

*Fix.* The worker now sends the `user.message` and starts the reference loop afterward.

*Second finding.* A staging image pinned an SDK release older than 1.19.0. Permission policies on custom tools arrived in `@anthropic-ai/sdk` 1.19.0, and the reference loop needs that version or later, so the team raised the pin in every environment.